`client.beta.agents` is the Ruby SDK's beta namespace for managing agents in Claude Managed Agents. An agent is the persistent object that holds a model, a system prompt and tools. Four calls cover its lifecycle: `create` makes the agent, `update` changes it, `versions.list` enumerates its versions, and `archive` archives it. The last three act on an agent that already exists, so each takes the agent ID as its first positional argument.

```ruby
require "anthropic"
client = Anthropic::Client.new

# agent was returned earlier by client.beta.agents.create
client.beta.agents.update(
  agent.id,
  version: agent.version,
  system_: "You are a helpful coding agent. Always write tests."
)
client.beta.agents.versions.list(agent.id)
client.beta.agents.archive(agent.id)
```